When someone asks for an answer engine optimization (AEO), generative engine optimization (GEO) or AI SEO audit, the useful findings for a single page are whether AI search can reach it and read it, whether it answers its question, and what needs improving. Atlan's AEO Skills plugin for Claude delivers this for one page of the user's own site through the skill named `aeo-audit`.